**Q: Need the full tool list for Claude's Airtable connector. How many, and what are they called?**

The Airtable connector's listing in the Claude marketplace on claude.com names 12 tools. In the alphabetical order the listing uses, they are:

```
create_field
create_records_for_table
create_table
get_table_schema
list_bases
list_records_for_table
list_tables_for_base
ping
search_bases
update_field
update_records_for_table
update_table
```

Grouped by prefix, three names begin with `create_`, three with `list_` and three with `update_`. The remaining three are `get_table_schema`, `search_bases` and `ping`. The listing describes the connector as a way to ask questions about Airtable data, create and update records, and analyze that data through conversation with Claude.